The Claude Science adoption roadmap, part of Anthropic's Claude Science product guide, describes a three-phase sequence that it says most successful rollouts will follow. A team first lays the foundation, then runs a pilot inside one or two computational groups, and finally scales out across R&D. The document-facing Claude surfaces, Claude Cowork and Microsoft 365, come online alongside these phases as adjacent functions ask for them.